**Python + Claude Platform on AWS: is plain `pip install anthropic` the right install, and which class do I import?**

Install the package with its `aws` extra, and import `AnthropicAWS`. Claude Platform on AWS is Anthropic-operated access to Claude through AWS infrastructure, and this class is its Python client.

```bash
pip install -U "anthropic[aws]"
```

```python
from anthropic import AnthropicAWS

client = AnthropicAWS()
client.messages.create(
    model="claude-opus-5-6",
    max_tokens=1024,
    messages=[{"role": "user", "content": "Hello"}],
)
```

Called with no arguments, `AnthropicAWS()` takes the AWS region and the workspace ID from the environment. Set `AWS_REGION` and `ANTHROPIC_AWS_WORKSPACE_ID` first, since both values are required and neither has a default. The workspace ID routes requests to your Claude workspace. The model ID, `claude-opus-5-6`, is written bare, with no provider prefix.